After a reorganization, Kwame's team laptops joined an admin console organization. For months their device profile had blocked Claude Desktop from running SSH Code sessions on servers with no working sandbox. Now a developer mentions that one such server accepts sessions again.

The block came from `sshHostSandboxUnavailable` set to `refuse`, the Claude Desktop key that stops sessions on hosts where the policy's sandbox can't start. Once a device moves to an admin console organization, a `refuse` that comes from the device's profile no longer applies, and neither does one from that profile's bootstrap server. Where the Enterprise Admin Console delivers the configuration, the key has to be set in the console, so Kwame sets it there. To spot sessions that started under `refuse` without a confirmed sandbox, he watches for `refuse_set` on the sandbox event in his collector.